**Using `webhook-id` and `webhook-timestamp`**

`webhook-id` names a single Inference hooks delivery to an AI security server, the verdict service of a Claude Enterprise organization. Its value equals `request_id` in the body, it works as an idempotency key, and it comes first in the signed payload. `webhook-timestamp` gives the moment of signing as Unix seconds in a decimal string. Reject it when it differs from the server's clock by over 5 minutes, earlier or later. In Python:

```python
TOLERANCE_SECONDS = 300

signed_at = int(timestamp)
out_of_tolerance = abs(time.time() - signed_at) > TOLERANCE_SECONDS
```